**Any destination, full cache-write price**

Writing the next model's cache at full price is the cost of one kind of retry on Claude Platform, and an unrestricted choice of model comes with it. This describes resending a request yourself after Claude Haiku 5.5 declines it. Fallback credit, which a retry redeems by sending a credit token, doesn't exist for that model. Before stripping reasoning from the history, check the target: earlier thinking blocks belong in the retry whenever the new model can read them, which some models can for Claude Haiku 5.5.